**Q: I'm building a cobrowse feature with the Zoom plugin for Claude, and I assume the reconnection guidance only covers dropped network connections. Is that right?**

Only partly. The partner-built Zoom plugin in Anthropic's knowledge-work-plugins GitHub repository includes a skill named cobrowse-sdk, and that skill has an example page titled Auto-Reconnection. The page names two situations. It says to "Implement reconnection handlers for transient network interruptions and refresh scenarios." Brief network dropouts are one case your handlers should cover, and refresh scenarios are the other. The page itself is short: beyond that instruction, it refers readers to two other documents, listed as "Get Started" and "Features (official)".